**Briefing: reported AI results at TELUS**

*Company.* TELUS, headquartered in Canada, is a communications technology company with 20 million global customers. Its business covers telecommunications, healthcare, agriculture, security and digital solutions. Anthropic's customer story on TELUS describes how the company brought Claude into the everyday workflows of its team members.

*Figures.* The numbers below are the key AI results given in that customer story, with cumulative totals counted up to the time it was written.

| Measure | Reported result |
|---|---|
| Team members actively using generative AI | 57,000 |
| Custom AI solutions created by team members across all departments | 13,000+ |
| Time saved per AI interaction | 40 minutes |
| Hours saved to date | 500,000+ |
| Large-scale GenAI (generative AI) solutions | 47 |
| Benefits driven by those large-scale solutions to date | Over $90 million |
| Speed at which engineering teams ship code | 30% faster |

*Reading the table.* Two counts of solutions appear and should be kept apart. The figure of more than 13,000 refers to custom solutions that team members created, while the dollar benefit is attached to the 47 large-scale solutions.

*Executive comment.* Jaime Tatis, Chief AI Officer at TELUS, said the company had transformed how 57,000 team members work in "just a couple of years." On the relationship with Anthropic, Tatis said: "Our partnership with Anthropic has been invaluable. Their commitment to building reliable, ethical AI aligns perfectly with our vision for democratizing AI access while maintaining trust and safety."